# Code review: summarizing group events from the Claude Compliance API

This Python function describes one activity object from the `data` array that `GET /v1/compliance/activities` returns.

```python
def describe(a):
    org = a["organization_id"].strip()
    if a["type"] in ("group_created", "group_deleted"):
        return f"{org}: admin changed {a['group_name']}"
    if a["type"] == "group_member_addition_failed":
        return f"{org}: nobody was added"
    if a["type"] == "group_member_removal_failed":
        bots = [m for m in a["member_ids"] if m.startswith("svac_")]
        return f"{org}: {len(bots)} service accounts affected"
```

**Line 2.** On group activities, `organization_id` and `organization_uuid` are optional and nullable, so this line can raise an error. Use `a.get("organization_id")`. The fields `id`, `created_at` and `type` are optional too, with `type` defaulting to the activity name, while `actor` is required.

**The created/deleted branch.** Only `group_created` has `group_name`. A `group_deleted` activity identifies the group by its tagged `group_id` alone, so the lookup fails on deletions. The word "admin" is also unsafe, since either event can come from an RBAC (role-based access control) admin or from SCIM provisioning. Read `actor`, which can be an `APIActor`, a `UserActor`, an `UnauthenticatedUserActor` or another variant.

**"Nobody was added."** This message may be false. A failed add request may have added some of the requested members before it failed, and `member_ids` names the members that it attempted to add. Report the outcome as possibly partial.

**The `svac_` filter.** The count will always be zero. Failed removals record `member_ids` as user IDs in every case, because service account status is established only when a removal succeeds. Some members may also have been removed before the failure, and the optional `member_ids` field needs `a.get("member_ids", [])`.